Suppose a prompt asks about something that happened in July 2025. For Claude Opus 4.5, that month sits in a gap: it is inside the period covered by training data, which extends to August 2025, but after May 2025, the last month through which the model knows things most extensively and reliably. The May date is called the reliable knowledge cutoff, and the August date is the training data cutoff. The model itself came out later, on November 24, 2025.